# The `license` field in Agent Skills

`license` is an optional field in the YAML frontmatter of an Agent Skills `SKILL.md` file, and it specifies the license applied to the skill. The recommendation is to keep the value short, giving either the name of a license or the name of a license file bundled with the skill. A license name looks like this:

```yaml
license: Apache-2.0
```

A pointer to a bundled file looks like this:

```yaml
license: Proprietary. LICENSE.txt has complete terms
```